Seconds of blank followed by a paragraph is how the README of Anthropic's road trip planner quickstart describes its chat when previews are absent. To show a turn live, a Claude Managed Agents client asks for previews mixed into the buffered event log: reply text token by token (`agent.message`) and a signal as soon as extended thinking begins (`agent.thinking`). The stream also carries tool calls, results, retries and usage. Previews are requested by adding `event_deltas[]=...` to this endpoint:

```
GET /v1/sessions/{id}/events/stream
```